**Annotated intake form for new EFS end customers**

Sales engineers at a platform fill in this form before onboarding an end customer to Enterprise Frontier Safeguards (EFS, beta) on Claude Models on Google Cloud (Google managed). The standard path suits a new customer who uses the platform's product and the platform's bucket: create a user profile (the record whose ID goes on each of that customer's requests) and mark it eligible. A "yes" on any of questions 1 to 5 changes that path.

**1. Is there already a user profile for this company? ☐**
*Note:* Keep it. Mark the existing profile as eligible and do not create a new one.

**2. Does the company buy API access from us? ☐**
*Note:* Create the profile with `access_type` set to `passthrough`. In the Java and PHP SDKs the field is `accessType`, and in C# and Go it is `AccessType`.

**3. Does the company serve Claude to customers of its own? ☐**
*Note:* The customer eligibility rules apply.

**4. Does the company need its own bucket? ☐**
*Note:* Follow the procedure for a customer-held key and bucket, beginning with a request to the Anthropic account team for the full steps. Then answer 4a.

**4a. Has any other organization had EFS buckets in the company's intended Google Cloud project in the last 33 days? ☐**
*Note:* Count other platforms' organizations and also the company's own. If yes, ask the company to use a separate project for its buckets.

**5. Are the people using our product unable to prompt the model? ☐**
*Note:* The rules for such products apply.